**Briefing: how Canopy stores, finds and exports data**

*Subject.* Canopy is the JIRA-like project management application specified in `prompts/canopy/BUILD_PLAN.md`. That build plan, which covers core functionality and aesthetic guidelines in detail, belongs to anthropics/riv2025-long-horizon-coding-agent-demo, a GitHub repository that Anthropic built for the AWS re:Invent 2025 demo. The repository is archived and receives no maintenance.

*Storage.* All of Canopy's data is to live in DynamoDB, reached through a Lambda API. On the frontend, React Query handles caching, optimistic updates and background refetching. No save button exists in the design, because each mutation (a change to data) fires an API call and saving is therefore automatic.

*Retrieval.* The plan asks for a JQL-like query language, filters that can be saved for reuse and exported for sharing, and a history of recent searches. Full-text search relies on MiniSearch and covers the summary, description and comments of issues. A quick filter offers text search within the current view.

*Change history.* Every change to an issue is tracked, with activity types such as created, updated, commented and status changed. Entries appear in two places: the activity tab of the issue detail and an activity feed on the dashboard. The plan states "No external logging (local only)".

*Portability.* Users can export one project or all data to JSON, import a project from JSON, and import from CSV in a basic format. An option to clear all data is also specified.